`AnthropicBedrockMantle` is the client in Anthropic's Python SDK for calling Claude in Amazon Bedrock through the bedrock-mantle endpoint. A client is the object your code sends requests through. This file creates one for `us-east-1`, sends "Hello, Claude" to Claude Sonnet 5 by its model ID, and prints each text block of the reply.

```python
from anthropic import AnthropicBedrockMantle

client = AnthropicBedrockMantle(aws_region="us-east-1")

message = client.messages.create(
    model="anthropic.claude-sonnet-5",
    max_tokens=1024,
    messages=[{"role": "user", "content": "Hello, Claude"}],
)

for block in message.content:
    if block.type == "text":
        print(block.text)
```